**Troubleshooting: Claude is not reaching an MCP server through MCP Tunnels**

MCP Tunnels (private beta) has two components on your side: cloudflared, which is Cloudflare's tunnel agent, and the MCP Gateway, which Anthropic provides. Each has its own network path, so check them one at a time.

**Do not open an inbound port.** None is needed. cloudflared makes an outbound-only connection to Cloudflare's edge, so the firewall rules to inspect are the outbound ones.

**Check cloudflared's egress.** It must reach the Cloudflare edge on port 7844, TCP and UDP, in the ranges 198.41.192.0/19 and 2606:4700:a0::/44. Compare your rules with Cloudflare's tunnel firewall documentation, which is the authoritative IP list.

**Check the setup path.** Tunnel provisioning is a one-time step that needs outbound access to api.anthropic.com:443.

**Check the path from the gateway to your servers.** The MCP Gateway must be able to reach your MCP servers. If you deployed with Helm and enabled the chart's `networkPolicy` value to enforce the egress restriction, confirm that `networkPolicy.mcpServers` covers your upstream servers with pod label selectors or CIDR ranges.

**Check the routes.** After terminating the inner TLS layer, the gateway picks the MCP server for each request by subdomain. In a Helm deployment that mapping lives in `values.yaml` under `gateway.config.routes`, which needs at least one route. Every route pairs a subdomain prefix with an upstream MCP server URL, so verify both halves.

**Check the upstream address.** The gateway validates upstream IPs to help prevent server-side request forgery (SSRF). In Helm, fields under `gateway.config.*` pass through to the gateway's config file, and `upstream.allowed_ips` is one of the commonly adjusted ones.